**Can I drop `--comment` from the `/code-review:code-review` prompt in my Claude Code GitHub Action workflow? It looks optional.**

Leave it in if you want the review to show up on the pull request. In a Claude Code GitHub Action workflow that runs the `code-review` plugin's skill, `--comment` is the flag that gets the review posted there. When Claude finds issues, each one becomes an inline comment. When it finds none, you get a single summary comment.

```yaml
prompt: "/code-review:code-review --comment ${{ github.repository }}/pull/${{ github.event.pull_request.number }}"
claude_args: '--allowedTools "mcp__github_inline_comment__create_inline_comment"'
```

The `claude_args` line shown beside it also has to stay, because it is what starts the MCP server that posts inline comments.